**I administer Claude Enterprise for my company. Where can I see the security settings for the Claude tools in our Office apps?**

Look in the security center. Claude Enterprise admins can review the security controls for Claude in Excel, Word, PowerPoint, and Outlook there. That covers all four applications, so an admin checking on Claude in Outlook goes to the same security center as one checking on Claude in Excel. The capability was announced for admins on the Claude Enterprise plan specifically.